**`AnthropicClient`, `ToolRunner` and `BetaUserMessageParam` in one C# program**

`new AnthropicClient()` creates the client of the Claude C# SDK. Its `client.Beta.Messages.ToolRunner` method takes a `MessageCreateParams` and then a list of `BetaRunnableTool` objects, and returns the tool runner, a beta helper that executes Claude's tool calls. `BetaUserMessageParam` carries the user turn, and `await foreach` reads the messages.

```csharp
var client = new AnthropicClient();
var runner = client.Beta.Messages.ToolRunner(
    new MessageCreateParams
    {
        Model = Model.ClaudeOpus5_6,
        MaxTokens = 1024,
        Messages = [new BetaUserMessageParam { Content = "What's 15 + 27?" }],
    },
    [calculateSumTool]
);
await foreach (var message in runner)
{
    Console.WriteLine(message);
}
```